**Telling final Zoom captions from the rest**

Deciding whether a live caption is final comes down to one comparison on the SDK's caption object, `info`, in the Windows Video SDK example of the partner-built Zoom plugin from Anthropic's knowledge-work-plugins repository:

```cpp
msg.isFinal = (info->getMessageType() == 
               ZoomVideoSDKLiveTranscriptionOperationType_Complete);
```

The result is stored alongside `speakerName`, `text` and `timestamp`, and the whole record goes to a `std::function` handler that the user supplies. That record, `msg` above, is a `TranscriptionMessage` struct.